Fin is Anthropic's AI support bot, reached through the support messenger in Claude, the Claude Console and the Help Center. Chatting with Fin has no impact on Claude usage limits or on spend limits. A user can describe a problem, answer Fin's follow-up prompts and continue the exchange without any of it counting toward either limit.